A connector can be named differently by different sources: one calls it "mcp-atlassian" and another calls it "Atlassian MCP server". In the connector usage analytics that the Claude API gives Claude Enterprise organizations, both spellings appear as "atlassian". This name normalization is part of Get Connector Usage (`GET /v1/organizations/analytics/connectors`), which is called with a `read:analytics`-scoped API key.